What is the smallest sensible definition of a coding helper? A solo developer maintaining a Ruby library for knitting patterns wants one that works on code, stays off the internet, and may stop to ask before acting.

With Claude Managed Agents and the Ruby SDK, a single call defines it on `claude-opus-5-6`:

```ruby
agent = client.beta.agents.create(
  name: "Coding Assistant",
  model: :"claude-opus-5-6",
  system_: "You are a helpful coding assistant.",
  tools: [
    {
      type: "agent_toolset_20260401",
      default_config: {permission_policy: {type: "auto"}},
      configs: [
        {name: "web_fetch", enabled: false},
        {name: "web_search", enabled: false}
      ]
    }
  ]
)
```

Two Ruby details are easy to miss: the model ID is written as a Symbol, and the system prompt keyword is `system_:`, whose trailing underscore avoids shadowing `Kernel#system`. Both web tools are disabled in `configs`. The `auto` permission policy lets a call pause for approval, so the event loop must answer it, with `deny` when nobody is watching. The returned `agent.id` gets stored and reused for sessions.